**Identifying which step of a Zoom chain was refused**

An error that begins `Authorization failed at step` tells a developer which operation in a multi-step Zoom workflow received an HTTP 403 response. The text puts the operation's name in quotes and follows it with the message from the API response:

```javascript
        throw new Error(`Authorization failed at step "${op.name}": ${error.response.data.message}`);
```

Only status 403 gets this rewording; other failures propagate as the original error through `throw error`. The behavior is part of the `executeAuthorizedChain` pattern, an example for an application's own backend in the Zoom plugin's authorization-patterns reference.